**Q: I finished AI Fluency: Framework & Foundations last term and enjoyed it. How does Teaching AI Fluency relate to it? I'm trying to work out what new question it's supposed to answer.**

Teaching AI Fluency, a Claude Academy course for educators, builds on feedback and questions that arose from the earlier course you took, AI Fluency: Framework & Foundations. The question it sets out to answer is this one: "how can I apply this framework to my personal teaching practice?" The framework meant there is the AI Fluency Framework. Having completed the earlier course, you can expect Teaching AI Fluency to turn toward how you, as an educator, put the framework to use in your own teaching.